Notifications that external storage has failed or recovered arrived as webhook events in Anthropic's Python SDK on 2026-11-23 (release 2.13.0). Equivalent failure and recovery events for external keys came on 2026-11-17 (release 2.10.0). The event for a user profile's program status update, `user_profile.program_status_updated`, dates from 2026-11-09 (release 2.7.0). The earliest piece, shipped on 2026-10-20, was version 1.17.0 with its organization webhook endpoints and user profile enforcement events.